**Q: A new QA engineer joins next week, but our Claude Linked billing app has already been submitted. Can she still be made a tester? And how do we hear the verdict?**

Yes, add her. Once you submit a Linked billing app (Claude Platform OAuth, in beta), its status is **In review**, and you can keep adding and removing test users, the named people who may link their organizations before the app is live. Existing test users keep their connections. Both things stay true after a **Not approved** result.

When the review ends, the app's page in the Claude Console displays the result. Anthropic usually also emails it to the person who published the app, so if a colleague clicked submit, ask that colleague or check the app's page.